End customers have separate user profiles, yet a storage or key problem can hit several of them together. On Claude Models on Google Cloud (Google managed) with Enterprise Frontier Safeguards (EFS, beta), an unavailable resource affects every end customer who relies on it and nobody beyond that group. The reason is how resources are assigned: for each region, everyone in the platform's Google Cloud project shares the project's bucket and its encryption key.